**Which number does each page get?**

*Opening user turn: a pre-fetched "Product Overview" result. Later `tool_result`: a "Pricing Plans" result. What indices come back?*

The overview is cited as `search_result_index: 0` and the pricing page as `search_result_index: 1`. In the Claude Messages API, that field gives the 0-based position of the cited `search_result` block among all such blocks in the request, and the overview appears first. Being the first result from the tool doesn't make the pricing page 0. With citations enabled on both blocks, a citation of the pricing page from `claude-opus-5-6` looks like this:

```json
{
  "type": "search_result_location",
  "cited_text": "Acme Dashboard is available on the Starter plan at $10 per user per month and the Enterprise plan with custom pricing.",
  "source": "https://docs.company.com/pricing",
  "title": "Pricing Plans",
  "search_result_index": 1,
  "start_block_index": 0,
  "end_block_index": 1
}
```